**Seventeen TRES skills in one reference list**

Seventeen skills of the TRES Finance plugin for Claude Code appear in a single name-and-description table, placed in the step where feedback is tied to a specific skill or MCP tool. A note beneath it asks maintainers to "update this table when new skills are added to the plugin." The table lives in `tres-request-skill-update`, which counts itself as one of the 17.